**I've been hunting for a renew-certificate subcommand for the dispatcher in self-hosted Claude Managed Agents. What am I missing?**

Renewal reuses commands from the Kubernetes install. The dispatcher, which runs in the `cma` namespace and assigns each session a sandbox pod, has a certificate that is valid for 825 days. Before it expires, return to the install step named "Create the sandboxes' namespace and certificate." Run that step's `openssl` command again, followed by the two `kubectl` commands that come after it. Finish by restarting the dispatcher:

```bash
kubectl -n cma rollout restart deployment/cma-dispatcher
```

This is a separate job from renewing the environment key, which is valid for 365 days and has its own procedure.